A travel-planning assistant on Claude Sonnet 5.5 has flight and hotel search tools. Its developer wrote a retry loop because the automatic recap of long conversations sometimes arrives blank. The assistant uses threshold compaction, the beta Messages API feature enabled with a `compact_20260112` edit, which summarizes older context at a token trigger.

The blank result is a `compaction` block with `content: null`. It can appear when the request includes `tools` and the model calls one during summarization without writing the summary. The prevention is to set the compaction `instructions` to a prompt that explicitly rules out tool calls, such as:

```text
Summarize the transcript inside <summary></summary> tags. Include relevant information in the summary for continuing the task in the next context window. Do not call any tools while writing this summary; respond with text only.
```

Message threads are an exception, because they don't accept `instructions`.